A chess coaching app shows a board diagram from a remote tool. When the student taps "Explain this position," the follow-up fails with a 400 error. That button's code path still sends `mcp-client-2025-11-20`.

The app uses the MCP connector (beta), which calls remote Model Context Protocol (MCP) servers from the Messages API. Once a conversation holds an image inside an `mcp_tool_result` block, the block that carries a tool's output, every later request containing it has to send `mcp-client-2026-11-21`. Any other `mcp-client` header on such a request returns a 400 error.

To continue correctly, the app returns the assistant message exactly as received, adds the student's new message and keeps `mcp-client-2026-11-21` as the only MCP beta header. One cost comes with this: diagrams that are sent back count toward the request's image limits, which matters when a lesson walks through many positions.